**The MCP Inspector V2 Working Group and its architecture**

Within the Model Context Protocol (MCP) community, the Inspector V2 Working Group is the group responsible for building Inspector V2. Inspector V2 is a new web-based MCP inspector, redesigned from the ground up with two goals: maintainability and reliability.

The central piece of the design is Inspector Core, a new shared-code architecture. It provides common MCP and protocol interfaces to every Inspector front-end, and its purpose is to maximize code reuse across the Web, CLI and TUI implementations. Alongside Inspector Core, the group delivers a comprehensive testing apparatus.

Three front-ends are in scope, and all of them live in the `modelcontextprotocol/inspector` repository:

| Front-end | What it is |
| - | - |
| Web Inspector UI | A browser-based inspector built on Mantine and TypeScript |
| CLI Inspector | A command-line interface that shares Inspector Core |
| TUI Inspector | A terminal UI that shares Inspector Core |

A person who works in a browser is served by the Web Inspector UI, a person who wants commands is served by the CLI Inspector, and a person who wants a user interface inside the terminal is served by the TUI Inspector.

The effort is organized as a Working Group because of its breadth. It spans UI, protocol tooling and test infrastructure, and no single maintainer owns all of those areas, so several maintainers have to collaborate on it.